An operations analyst has connected a capable model to her company's processes, yet the agent still stumbles on unusual cases that nobody wrote down. She wonders where to look first.

Victor Hunt, CEO of Zingage, described a related lesson in Anthropic's case study. Zingage builds AI agents for home care agencies on Claude, and it found Claude Sonnet 4.5 the best balance for most workflows after also evaluating Claude Opus 4.5. Hunt said: "When the underlying reasoning is strong, the weakest link quickly becomes the instructions you give it." He added what Zingage did in response: "That pushed us to get much more rigorous about how we document workflows and edge cases, which ultimately made the whole system better." Following Hunt's account, the analyst would start with her written workflows and edge cases.